The elapsed-time technique (a sentence saying time matters plus a clock like `[elapsed 252s]`) is a gentler tradeoff than lowering effort on Claude Opus 5.5. On the Claude API, a single agent at `medium` effort with both changes beat the same agent at `low` effort by 9.2 points on the DRACO research benchmark, 2.5 on Humanity's Last Exam (HLE) and 11.0 on Anthropic's internal physics set. In exchange, its typical task took longer than at `low` by a factor of 1.2 to 3.2.